**We use structured outputs on the Claude API. Can we still keep the prompt cache warm with those zero-token replay requests?**

No. A keep-alive request replays the previous request with `max_tokens: 0` to refresh the 5-minute cache, and the API rejects a `max_tokens: 0` request that sets any of these:

- `thinking.type: "enabled"`
- structured outputs
- a forced tool choice

For workloads that use one of them, buy the 1-hour cache duration in place of keep-alive requests. Thinking doesn't rule out keep-alive in every form: the default adaptive thinking on Claude Fable 5.1 and Claude Fable 5.2 is accepted with `max_tokens: 0`.